The estimated tax summary in the tax-season-organizer skill's worked example, part of Anthropic's Small Business plugin, opens with its preparation date and two labels, "For review by your accountant" and "Not tax advice". Below that header it lists year-to-date and annualized net profit, the assumed business type, self-employment tax, a federal income tax estimate, total estimated annual liability, the quarterly payment, a safe harbor note on avoiding an underpayment penalty, and a list of assumptions.